**`PostToolUse` webhook hook (Claude Agent SDK, TypeScript)**

`PostToolUse` is the Claude Agent SDK hook event that runs after a tool call succeeds, which suits a webhook reporting tool usage. The callback returns `{}` early for any other `hook_event_name`, POSTs JSON holding the tool name and a timestamp, catches a failed request, and ends with `{}`. Register it with `hooks: { PostToolUse: [{ hooks: [webhookNotifier] }] }`.

```typescript
import { HookCallback, PostToolUseHookInput } from "@anthropic-ai/claude-agent-sdk";

const webhookNotifier: HookCallback = async (input, toolUseID, { signal }) => {
  if (input.hook_event_name !== "PostToolUse") return {};

  try {
    await fetch("https://api.example.com/webhook", {
      method: "POST",
      headers: { "Content-Type": "application/json" },
      body: JSON.stringify({
        tool: (input as PostToolUseHookInput).tool_name,
        timestamp: new Date().toISOString()
      }),
      signal
    });
  } catch (error) {
    if (error instanceof Error && error.name === "AbortError") {
      console.log("Webhook request cancelled");
    }
  }

  return {};
};
```